# The Supersei CRM Connector for Claude

Supersei CRM is a connector listed in the Claude marketplace on claude.com. It links Claude to Supersei so that a user can run the sales CRM (customer relationship management system) from a conversation. Its scope covers leads, calls, WhatsApp, meetings, campaigns, reports and workspace setup. The marketplace listing describes Supersei itself as "a sales CRM for teams that live on WhatsApp and the phone."

## Acting as the user

The connector lets Claude both read a Supersei workspace and operate it. Claude does this on the user's behalf and as that user, holding exactly the permissions the user holds.

The listing explains how this works. Claude signs in to Supersei with the user's Supersei email and inherits that person's role, and the role decides what is visible:

- An agent sees their own leads.
- A manager sees their team.
- An admin sees the organisation.

Two colleagues who put the same question to Claude through the connector may therefore be working from different sets of leads. An agent who asks about leads is drawing on their own, while that agent's manager is drawing on the team's.

## Plans and disconnection

No particular Supersei plan is required. The connector works with all of them, trials included. A user who wants to end the connection can do so at any time and has two places to do it: from Claude, or from Settings > API keys.